**Worked example: one weekly product update, four prompts**

A product manager on a paid plan uses the Claude in Chrome browser extension to prepare a weekly update, with Amplitude and Mixpanel logged in and open.

*First prompt.* She states which metrics matter and where each one lives: weekly active users (WAU), signups and retention from Amplitude; feature adoption, onboarding conversion and top events from Mixpanel. She also asks for the output as a summary she can paste into the weekly product update.

Claude returns one summary covering both tools, with sections labelled by source. It shows new signups at 1,847 against 1,623 last week (+13.8%), onboarding conversion at 71%, and a brief recap in prose.

*Second prompt.* The 71% looks off to her, so she has Claude investigate before anything is shared:

> The onboarding conversion dropped from 78% last week. Can you go into Mixpanel and show me where in the flow people are dropping off?

*Third prompt.* She decides the update needs revenue figures too. Starting over is unnecessary, since Claude can look in a new tab and extend the existing summary:

> Can you also pull our revenue metrics from Stripe? I need MRR, new subscriptions this week, and churn rate. Add them to the summary.

*Fourth prompt.* With the summary finished, she asks Claude to reformat it and post it directly to her team's Slack channel:

> Can you turn it into a few bullet points and post it to #product-weekly in Slack? Just the highlights and anything that changed significantly.